On Aisha's team, pull requests from careful engineers get checked, while rushed ones from others sometimes merge with barely a glance. As engineering manager, she wants every change looked at, not only the ones whose authors remember to ask.

One step in Anthropic's Claude Code, Level 2 workshop targets exactly this. Participants write a REVIEW.md file and set up automated code review in GitHub, so that every pull request gets reviewed, not just their own. Because the setup happens in GitHub, the workshop asks attendees to bring a GitHub account that can add a GitHub Action to a repo. Anthropic says participants leave with a REVIEW.md and automated code review running on every pull request, which is the coverage Aisha is after.